**Q: I've used template tools for years, and they usually ignore where the requester is located. What does Anthropic's legal plugin do about jurisdiction when it drafts a response?**

The `/legal-response` skill in Anthropic's Legal Productivity Plugin lists four jurisdiction-specific adjustments for Claude to make. It should verify that cited regulations are correct for the requester's jurisdiction, adjust timelines to match applicable law, include jurisdiction-specific rights information, and use jurisdiction-appropriate legal terminology.

One caution comes from the plugin's README: the default playbook examples reflect U.S. legal positions and jurisdictions (Delaware, New York, California). Teams under other legal systems must customize the playbook in `.claude/legal.local.md` before relying on the plugin's analysis. The plugin does not provide legal advice.